**`run()` and plain `poll`: single-process workers**

`EnvironmentWorker` with `run()` (Go: `Run()`) both claims sessions and runs them, all in one process. So does `ant beta:worker poll` when `--on-work` is left off. In self-hosted Claude Managed Agents (beta), a worker of this kind carries the work item's secret, the credential Anthropic issues for a session, from the claim to the session with no help from you. Forwarding becomes your job only when code you wrote stands between the claim and the worker.